# Spend caps on a Claude apps gateway

When Claude Code connects through a Claude apps gateway, the gateway's operator can set a spend cap on your usage. Reaching that cap produces a lowercase message:

```text
spend limit reached · resets Nov 30, 4pm (America/Los_Angeles)
```

From that point the gateway blocks your requests. The block ends when the operator raises the cap or, for a cap above $0, when the cap resets.

Each blocked request gets a `429` response that the gateway marks `x-should-retry: false`. Because of that mark, Claude Code in the terminal prints the message without retrying the request.

## Reading the reset information

The end of the message tells you how long the block lasts.

| What the message shows | What it means |
| :- | :- |
| A reset time | Wait until that time. |
| A date alone, as in `resets Dec 1` | Wait until 00:00 UTC on that date. |
| Neither a time nor a date | The cap is $0, or the gateway runs a version earlier than v2.1.225. |

Gateway servers from v2.1.225 until v2.1.319 used a different wording that named the cap's period along with its reset time:

```text
spend limit reached (daily; resets 2026-08-09 00:00 UTC)
```

## When to contact the operator

Three situations call for asking the gateway operator to raise the cap. The first is a message with no reset time or date. The second is a block that continues after the stated reset has passed. The third is a cap that you run into routinely.